The `/login` command in Claude Code gained two sign-in methods in version 2.1.345: Workforce Identity for Vertex AI and Microsoft Entra ID for Foundry. They are for organizations managed in Anthropic's Enterprise Admin Console, and this sign-in replaces gcloud or az. Workforce Identity admins have a step to finish before people update: they must register the redirect address that ends in `/gateway-sign-in/callback` with their identity provider. If that address is not registered, those people can't sign in.